**What actually shuts off a Claude service account key? I figured it belonged to whoever generated it.**

The key follows its service account, not its creator. A service account (its ID starts with `svac_...`) is a non-human identity that service account keys act as. Archive that service account and its keys stop working. Remove the user who created the key from the organization and the key carries on.

So if you're retiring a build pipeline, removing the engineer who set it up won't stop its key, but archiving the service account will. To manage service accounts through the Claude Admin API, use an access token with the `org:admin` scope, the only credential those endpoints accept.